"Claude Code power user customization: How to configure hooks" is an article from Anthropic dated December 11, 2025. It is written for developers who already know the basics of Claude Code and want advanced configuration. Hooks are triggers that run custom commands before or after certain actions in a Claude Code session. The article explains the eight hook types, when each one is the right choice, how to configure them, and how to debug them when things go wrong.